**A pre-approved command that is still reviewed because of its hosts**

Devon wrote a narrow allow rule for the script that syncs his game's asset files, expecting Claude Code to run it without any review. In auto mode, the permission mode where a classifier model evaluates actions instead of the user, the command still went to the classifier.

The cause was that this run of the shell command carried per-command allowed domains, meaning the hosts named for that particular command. Allow rules usually resolve an action immediately, but a shell command with per-command allowed domains routes to the classifier even when an allow rule matches. The reason is that a rule approves the command, not its hosts.

Devon's rule isn't broken. It doesn't speak for the network destinations attached to the command, so the classifier reviews them.